Dana inherits a deployment manifest from a colleague who has left. It contains an environment variable with a comment saying only "quiet startup", and she wants to know what it was there for.

```
CLAUDE_CODE_DISABLE_NONESSENTIAL_TRAFFIC=1
```

The manifest deploys Claude apps gateway, whose host process is the Claude Code CLI running `claude gateway`. Before v2.1.227, that host process sent startup telemetry, such as the product version and platform. Setting `CLAUDE_CODE_DISABLE_NONESSENTIAL_TRAFFIC=1` in the container environment turned it off, which matches the comment. The gateway's version is pinned in the organization's own image, so Dana should look up the pin. On a version earlier than v2.1.227, the variable is what stops the startup telemetry. From v2.1.227 on, `claude gateway` doesn't send telemetry to Anthropic. The variable had to be set in the container environment to affect the host process.